**Q: We're sketching storage for a Zoom Contact Center integration. Where is engagement data supposed to be kept, and do we need a backend database?**

The partner-built Zoom plugin for Claude (in Anthropic's knowledge-work-plugins repository) covers this in the Persistence Layer of its Contact Center architecture, which has two parts.

The first is a transient per-engagement state cache, a temporary store of state for each engagement. It can live in frontend local storage or in a backend session store.

The second is backend persistence, which the plugin marks as optional. It names two uses for it: long-running workflows and compliance logging. Long-term backend storage is therefore not a required part of the pattern, and the transient cache can sit on either the frontend or the backend.